"What actually happens once a release starts?" asked a technical writer who was documenting how the Claude Agent SDK for Python ships. In the claude-agent-sdk-python repository, the answer is one reusable GitHub Actions workflow, `build-and-publish.yml`, which both the automatic and the manual release call.

That workflow builds platform-specific wheels, the prebuilt Python packages, on 5 OS targets. It publishes to PyPI and updates the version files. It generates a changelog entry using Claude, pushes to `main`, and creates a git tag together with a GitHub Release.

The writer could therefore describe the PyPI upload, the changelog entry, the version file updates, the tag and the GitHub Release as outputs of the same workflow.